Set the request fields once, then send turns one by one: that is the Python pattern for a conversation that the Claude Messages API holds as a message thread (beta). No request goes out during setup, which accepts the fields of a regular Messages request. The setup call is `client.beta.messages.thread`, each turn goes through `send`, and the reply's `text` blocks carry the words.

```python
import anthropic

client = anthropic.Anthropic()

thread = client.beta.messages.thread(  # sends no request
    model="claude-opus-5-6",
    max_tokens=1024,
    cache_control={"type": "ephemeral"},
    system="You are a support agent for Acme. Keep replies short.",
)

thread.send({"role": "user", "content": "My package arrived damaged."})
reply = thread.send({"role": "user", "content": "What should I do next?"})

for block in reply.content:
    if block.type == "text":
        print(block.text)
```